The workstations at an architecture studio drive 3840×2160 monitors. A developer there is building an agent on Claude Opus 4.8 to rename layers and export drawings in a desktop design program, and has to decide how large the screen captures should be.

For computer use, the capability that lets the model operate a computer, Claude Opus 4.8 works across resolutions up to a maximum of 2576px / 3.75MP. The studio's native captures exceed that limit, so they need to be scaled down before sending. A sensible first choice is 1080p, which internal computer use testing showed to give a good balance of performance and cost.

The developer can enable the capability through the `computer_toolset_20260801` toolset or the `computer_20251124` tool version, begin at 1080p, and run the studio's own tests to find the ideal setting for its drawings.